**Q: I'm writing my first `canUseTool` callback with the TypeScript Agent SDK. Do I just return true or false?**

No, the callback resolves to an object. In `@anthropic-ai/claude-agent-sdk`, the result of a permission check is a `PermissionResult`, a union of two shapes told apart by `behavior`: one with `"allow"` and one with `"deny"`. This callback refuses one MCP tool and lets the rest through:

```typescript
canUseTool: async (toolName, input) => {
  if (toolName === "mcp__records__delete_record") {
    return { behavior: "deny", message: "Deleting records is not allowed" };
  }
  return { behavior: "allow", updatedInput: input };
}
```

Returning `null` (Claude Code v2.1.199 or later) is only for an app that already sent the `control_response` over its own channel, echoing `requestId`. In any other case, `null` leaves the tool call blocked indefinitely.